**To see the certificates on one of my tunnels, do I just send a GET to the same path I'd POST to when creating one?**

Yes. In Anthropic's Tunnels API, List Tunnel Certificates shares its path with Create Tunnel Certificate and differs in the HTTP method. Listing a tunnel's certificates looks like this:

```
GET /v1/tunnels/{tunnel_id}/certificates
anthropic-beta: mcp-tunnels-2026-06-22
```

The only path parameter is `{tunnel_id}`. Appending `/{certificate_id}` turns the request into Get Tunnel Certificate, which fetches a single certificate. The `anthropic-beta: mcp-tunnels-2026-06-22` header is required, and the Tunnels API is a research preview that may change without a deprecation period.